Removing an activity from a Zoom IQ deal uses the API called Delete activity from the deal. It is the single write operation attached to a pair of classic OAuth scopes labeled "View and manage deal activities", which otherwise cover List deals, Get deal information and Get deal activities, with deprecated versions of all four listed too. The Zoom plugin's `classic-scopes.md` file in anthropics/knowledge-work-plugins names the pair `iq_deal:write` and `iq_deal:write:admin`.